Claude Enterprise reporting on cost and usage, served by the Usage and Cost Analytics API and the Claude Enterprise Analytics API, saw two changes on December 22, 2026. First, `model`, `product` and `context_window` could now be `null`, for data from November 1, 2026 (UTC), and integrations should be updated to accept that value. Second, some costs started to show up while the month was still open instead of after it closed. Those earlier-appearing costs are not new charges.